`anthropic` 1.1.0 (Python) and `@anthropic-ai/sdk` 0.121.0 (TypeScript) are the Claude SDK releases from which the tool runner, a beta helper that runs the tool-use loop for you, resumes `pause_turn` by itself. That stop reason is returned when the API's sampling loop for server-side tools, like code execution or web search, reaches its iteration limit. The automatic resumes are not free with respect to the runner's cap: every one of them counts toward `max_iterations`. Earlier releases do not resume and end the runner on the paused turn.